**Q: I want one Claude Code skill to cover several file patterns. I believe `paths:` can take a list rather than a single glob. True?**

True, as of Claude Code 2.1.84. Since that release, the `paths:` field in frontmatter accepts a YAML list of globs, meaning wildcard patterns that match file paths. The change covers rules as well as skills. You can therefore write several patterns as list items under `paths:` in a single rule or skill, provided you are running 2.1.84 or later.